Two-thirds of the production use of AI coding tools among Datadog engineers came from Claude Code, over a period in which 90% of those engineers took up such tools for production work. That period was the four months leading up to a conference talk. Both numbers are claims made in the description of that talk, Datadog's Code with Claude San Francisco session about building a universal machine tool for Claude Code.